**I trust the MCP server I'm subscribed to, so can I paste event data straight into my model's prompt?**

You shouldn't. With MCP Events (the Beta extension `io.modelcontextprotocol/events`), a payload originates in an external system, such as a mailbox, a repository or an incident tracker, and the server passes it along. Trusting the server doesn't make that content safe: payloads are untrusted data and can carry prompt injection. An email subject line, for instance, could contain text written to look like instructions.

Handle an event payload the way you handle a tool result. Sanitize or sandbox it before it reaches a model.